Calling `POST /v1/agents/{id}/archive` in Claude Managed Agents treats existing and future sessions differently. A session, meaning a stateful interaction with an agent, that already uses the agent continues to run. A new session can't reference the agent at all. The agent object turns read-only, and there is no unarchive operation to reverse the change, so a production agent should never be archived as routine cleanup.